In a build pipeline for a mobile game, one C# step asks Claude to turn commit notes into a changelog and saves the result to disk. The step makes a streaming call, but nobody watches it run, so its loop exists only to reach the end of the reply.

When a streamed request needs no per-event handling, the Claude API C# SDK offers `.Aggregate()`. It yields the final `Message`, which the SDK builds with the content, tool inputs, stop reason and usage:

```csharp
var parameters = new MessageCreateParams
{
    Model = "claude-opus-5-6",
    MaxTokens = 64000,
    Messages = [new UserMessageParam { Content = "Write a changelog from these notes: fixed jump bug, added desert level" }]
};

var message = await client.Messages.CreateStreaming(parameters).Aggregate();
```

The loop can be deleted. Leaving it alongside `.Aggregate()` would be a mistake, since every pass over a stream sends a new request. Code that must also see events should collect them with `.CollectAsync(aggregator)` instead.